**Our branding flow runs in the background and people wander off to other tabs. Claude ends up waiting on a question nobody has seen. Any way to ping them?**

Add a `PermissionRequest` hook to your Claude Agent SDK app. Have it send a Slack message, push notification or email whenever `canUseTool` is about to block.

In a setup like the AskUserQuestion HTML previews demo, `canUseTool` is the server-side callback that receives Claude's `AskUserQuestion` call and waits until the browser returns an answer. The hook is useful when the flow runs asynchronously and the user isn't watching the browser tab. The demo doesn't include this hook, so you add it yourself as an extension.